The Bitly plugin for Claude includes six tools that deal with short links. Four of them carry the words "short link" in their identifiers: `create_short_link`, `get_short_link_details`, `update_short_link` and `delete_short_link`. The other two are named `expand` and `custom_backhalf`. All six appear in the tool list on the plugin's Claude marketplace page, alongside its analytics, QR Code and group tools.